A nonprofit's newsletter agent edits draft files with Anthropic's text editor tool and schedules mailings with a `schedule_send` function written in-house. The developer plans a helper that loops over every tool and attaches sample inputs to each.

That loop needs a condition. The field for samples on the Claude API is `input_examples`, and support depends on the kind of tool. User-defined tools, which carry their own `name`, `description` and `input_schema`, accept it, so `schedule_send` qualifies. Anthropic-schema client tools, such as the bash and text editor tools, are declared by a date-versioned `type`, and only some of them accept the field.

Before adding examples to an Anthropic-schema tool, look up the `input_examples` row of the Tool definition properties table in Claude's tool reference, which shows the kinds of tools that take it. The helper should skip any tool that the row doesn't cover.